Mei's agent starts a long test suite and carries on with other work while it runs. To learn when the suite ends, her Node app polls a log file every few seconds, which she finds clumsy.

The TypeScript Agent SDK already announces this in the message stream. An `SDKTaskNotificationMessage`, identified by `type: "system"` and `subtype: "task_notification"`, arrives when a background task completes, fails or is stopped. Its `status` is `"completed"`, `"failed"` or `"stopped"`. Background tasks include `run_in_background` Bash commands, Monitor watches and background subagents, so one handler covers all three kinds.

```typescript
import { query } from "@anthropic-ai/claude-agent-sdk";

for await (const message of query({ prompt: "Run the tests in the background" })) {
  if (message.type === "system" && message.subtype === "task_notification") {
    console.log(message.task_id, message.status, message.summary);
  }
}
```

Mei can drop the polling loop and update her interface from `status`.